Halfway through a sales call, a CRM agent's `lookup_account` tool gains a new field, and the app overwrites the definition in its request under the same name. On Claude Fable 5.2 this breaks preserved thinking: the set of `tools` is part of what each `thinking` block's `signature` records, so the changed definition no longer matches.

The Claude API can define a tool inside a message, which gives a same-name definition change an append-only form. That capability is a beta feature named `inline-tools-2026-09-15`, and it also covers a connector that re-lists its tools.

Without the beta, no natural append-only form exists. Renaming the tool and withdrawing the old one is possible but rarely worth it. The remaining route is to measure the cost, explicitly choose between `"error"` and `"drop_block"`, and log `input_transformations` or the 400s.